**Q: How do I get our React component library onto claude.ai from Claude Code?**

Run the `/design-sync [hint]` skill in the repo. It publishes your React design system to claude.ai as a Design System artifact, and you can optionally give the design system a name:

```
/design-sync Acme DS
```

Publishing the artifact takes Claude Code v2.1.329 or later plus a session that meets the requirements; if either is missing, the sync stops. Check how you connect as well, because `/design-sync` is unavailable on third-party providers and through a Claude apps gateway.